**Three causes behind one settings response**

A malformed UUID, an organization outside your key's coverage, and an endpoint that has not been enabled for your parent organization look identical to a client reading organization settings through the Claude Compliance API. Parsing the body cannot separate them, because the match is intentional: nobody can learn from the response whether a given organization exists. The message says the organization was "not found in this organization's hierarchy", and it arrives as a 404 of type `not_found_error` from `GET /v1/compliance/organizations/{organization_id}/settings`.